`client.Beta.Organization.Workspaces.ServiceAccounts.Add`, a beta method in the Anthropic Go SDK, adds a service account to a workspace. It sends POST /v1/organizations/workspaces/{workspace_id}/service_accounts and returns a `*anthropic.BetaServiceAccountWorkspaceMember`. The `List` method of the same sub-service sends GET to that path and returns `*pagination.PageCursor[anthropic.BetaServiceAccountWorkspaceMember]`. For both, the string argument is the workspace ID.

```go
client.Beta.Organization.Workspaces.ServiceAccounts.Add(ctx context.Context, workspaceID string, params anthropic.BetaOrganizationWorkspaceServiceAccountAddParams) (*anthropic.BetaServiceAccountWorkspaceMember, error)
client.Beta.Organization.Workspaces.ServiceAccounts.List(ctx context.Context, workspaceID string, params anthropic.BetaOrganizationWorkspaceServiceAccountListParams) (*pagination.PageCursor[anthropic.BetaServiceAccountWorkspaceMember], error)
```